**Q: As I understand it, what separates "agent teams" from an orchestrator with subagents is how long the workers stick around. Do I have that right?**

You do. Anthropic's April 2026 article on multi-agent coordination patterns identifies the difference as worker persistence. In orchestrator-subagent, the lead agent spawns a subagent for one bounded subtask, and the subagent terminates after returning a result. In agent teams, the workers, called teammates, stay alive across many assignments. They accumulate context and domain specialization, which Anthropic says improve their performance over time. The coordinator of an agent team assigns work and collects outcomes, but it doesn't reset workers between tasks, so a teammate builds context about its domain instead of starting fresh with each dispatch.